Package registries and code hosts reachable, web tools empty: one Claude Managed Agents (beta) environment behaves exactly this way. Sandbox code gets to public registries and code hosts because package managers are allowed, while web search and web fetch come back with nothing because no `allowed_hosts` entries are given under `limited` networking. In the Anthropic Python SDK, that setup is the following dictionary, handed as `config` with a `name` to `client.beta.environments.create`.

```python
config = {
    "type": "cloud",
    "networking": {"type": "limited", "allow_package_managers": True},
}

environment = client.beta.environments.create(name="coding-env", config=config)
print(f"Environment ID: {environment.id}")
```